**Q: Reviewing architecture before launch. All our guardrails live in the web app, and customers can also call our API, which reaches Claude directly. Problem?**

Yes, it can be. A non-promptable offering on Claude Platform needs limits that the product enforces on what end customers can send or see, and a route to Claude that skips the limit undermines it. If your web app has a limit but your API doesn't, the offering might still be promptable.

Checking for workarounds is one of the guardrails that keep limits working, so look for every other way a customer could reach Claude without passing the limit. Should you find a gap that can't be fixed promptly, treat the offering as promptable.